Anything a Claude Managed Agents session emits before a client's stream is open will not come through that stream, which carries later events only. Sending the prompt and connecting afterwards therefore leaves a gap in which the agent's earliest events can be missed. Reversing the order closes the gap. In the PHP SDK's beta namespace, that means calling `$client->beta->sessions->events->streamStream()` ahead of the `$client->beta->sessions->events->send()` call that carries the `user.message` event. This ordering is called stream-first.